**Our designers are buried in requests for decks and one-pagers. How did AirOps handle that with Claude?**

AirOps built an org-wide skill that encompasses its full visual and web design system. Skills are folders with instructions, scripts and resources that Claude can use to become a specialist at specific tasks. With this one, any AirOps team member can generate on-brand assets, slide decks and one-pagers without filing a design ticket. The AirOps MCP connector also gives every employee direct access to brand voice and visual guidelines, product knowledge and knowledge base content during creation. Anthropic's case study says infrastructure that would have taken months to build manually was embedded in daily workflows within a single quarter.